To decide when a download is finished, a travel agency's sync script counts the messages in each batch and quits once a batch comes back short. Long cloud Cowork conversations keep arriving incomplete.

Counting is unreliable on the Compliance API's remote session messages endpoint (Claude Enterprise organizations only), because a page can end early when the response reaches its size limit. A page with fewer than `limit` messages may have more behind it. The only end signal is a `next_page` of `null`; until then, the script keeps requesting with the `page` parameter.

`limit` defaults to 100 and has a maximum of 1,000. Messages arrive oldest first unless the request passes `order=desc`:

```bash
curl --fail-with-body -sS -G \
  "https://api.anthropic.com/v1/compliance/apps/sessions/remote/cse_01WpQrStUvXyZaBcDeFgHjK6/messages" \
  -H "x-api-key: $ANTHROPIC_COMPLIANCE_ACCESS_KEY" \
  -H "anthropic-version: 2026-10-21" \
  --data-urlencode "limit=1000" \
  --data-urlencode "order=desc"
```